Median Round Size is one metric that can replace Avg Pre-Money on a deal flow slide's stat card when pre-money and post-money valuations are undisclosed for most deals. In that case the table shows "—" and a footer annotation records the data limitation. A quiet sector is also stated outright, with "No transactions recorded in [Sector] during the period", on the reasoning that a lack of activity tells the reader something. Both data quality rules belong to funding-digest, a skill in the partner-built S&P Global plugin in the anthropics/financial-services repository.